**Case study: four questions from a reviewer who has only the lite report**

A reviewer joins a `/claude-api hillclimb` run, in which a Claude-powered app is changed and rescored on a fixed eval each round. The report builder on this machine is the lite one. The figures below come from an example status table, the markdown table with one row per round.

She opens `report.html` and asks where latency is. The lite report shows only the primary metric, so it cannot stand in for the status table. The team directs her to the markdown table pasted under the round's chat headline, which carries the guardrail, perf, `$/run` and `spend` columns. Only the full viewer's Summary tab (`report.html#tab=summary`) could take its place, since that tab is the same table, sortable and one click from the diff drawer.

Next she asks what `492 (1.0×)` compares against. The reference is round 0, the baseline: test 0.62, train 0.60, 19.8 s/turn, 480 output tokens, 3.1 tool calls and $2.60 per run. Later rows give out toks, tool calls and `$/run` with a ratio to those values.

Her third question is what happens now. The line beneath the table answers it: "Best so far: round 1 (test 0.70). Next: combine round-1 rule with `effort=medium` and re-check latency."

Finally, she offers some held-out cases that she wrote privately and suggests quoting their score from the run log. The team declines that arrangement. A reported number must land in the recorded `vN/` layout, the per-round directories, and that covers her cases and their raw results too.